**Google Cloud identity for the self-hosted Agent Proxy**

A Google Cloud identity is the account that Claude Code's self-hosted Agent Proxy acts as on Google Cloud. The proxy needs one in two cases only: when its secrets file reads values from Google Cloud Secret Manager, or when its secrets file adds Google Cloud tokens to sessions' requests. Otherwise, skip the setup. Give the proxy a service account, not a person's sign-in. The proxy finds the account in the way that Google Cloud's Application Default Credentials do.